# How to Run a Content Gap Analysis with the competitive-brief Method

A content gap analysis compares what you publish with what competitors publish. The competitive-brief skill, part of the marketing plugin in Anthropic's knowledge-work-plugins repository, lays out a method for Claude to follow, arranged here as steps.

**1. Map topics.** Build the Content Audit Comparison table. Each row is a topic or theme, each company's column lists the content it has on that topic, and a final column flags a gap, an opportunity or parity.

**2. Map formats.** Build the Content Type Coverage table, marking Y or N per company for eight formats: blog posts, case studies, ebooks/whitepapers, webinars, podcast, video content, interactive tools and templates/resources.

**3. Look for opportunities in five places.**
- Topics competitors cover that you do not are potential gaps in your content strategy.
- Topics you cover that they do not are potential differentiators to amplify.
- Formats they use that you do not are format gaps that could reach new audiences.
- Audience segments they address that you do not point to underserved audiences.
- Search terms they rank for that you do not are SEO content gaps.

**4. Judge quality.** The Content Quality Assessment asks five questions. Is the depth surface-level or comprehensive? Is the content regularly updated or stale (freshness)? Do posts get comments, shares and links (engagement)? Is the production value text-only or multimedia? Does the thought leadership offer original insights or rehashed content?

**5. Write the section.** Content Gap Analysis in the finished brief reports three things: topics competitors cover that you do not, or vice versa; formats they use that you could adopt; and keywords or themes they own versus opportunities they have missed.